Auto-approving only the Bash commands that begin with `npm test` calls for a filter finer than a tool name. Claude Code hooks provide one, since arguments can be written into the pattern that selects which tool calls trigger a hook. Anthropic shows this on a PermissionRequest hook, which acts before a permission dialog and there runs `/path/to/validate-test-command.sh`. The field that holds the pattern is the matcher:

```json
"matcher": "Bash(npm test*)"
```